**Token counting in streamed fallbacks**

Streamed server-side fallback handles text from the first model in a way that affects two sets of counts. Server-side fallback is the beta Claude API feature that retries a refused request on another model. If the first model wrote text before the fallback, that text is included in its output tokens. The fallback model's input tokens include it again. Both numbers appear in `usage.iterations`, on the entries for the two attempts.